Catching problems before a push is possible in anthropics/claude-cookbooks because a contributor can run, in Claude Code, validations whose logic is identical to the CI pipeline's. No extra step is needed to enable them, since the repository's slash commands appear automatically when Claude Code is used there. Local runs and CI both draw on the command definitions that the Claude Cookbooks keep in `.claude/commands/`.